**Some of my products keep getting rejected from Shopping ads. Is there anything in the Claude marketplace that deals with this?**

Yes. Windsor.ai for Shopping Feeds is a plugin in the Claude marketplace built for finding and fixing problems with product feeds and Shopping ads. The work is done from Claude, and Windsor.ai is the service that the plugin goes through. Its listing says that it shows which products are disapproved or demoted and why, which is the situation you describe. The plugin bundles a connector called Windsor Shopping, skills, commands such as `/feed-issues`, and an analyst named shopping-analyst.